Twelve cents per session separated first and second place on each model when Anthropic paused a 5-issue triage job for 45 minutes at a time. Second place went to `max_tokens: 0` keep-alive requests refreshing a 5-minute prompt cache: $0.71 USD on Claude Fable 5.1 and $0.65 USD on Claude Fable 5.2, not counting sessions in which such requests were lost. Last was the unrefreshed 5-minute cache, at $1.68 and $1.43 USD. The winner, at $0.59 and $0.53 USD respectively, was the 1-hour cache.